High confidence from a structure predictor is not enough for a miniprotein binder design to pass its check. When the confident prediction shows a pose other than the one that was designed, the design counts as having failed. Claude is told to state this caveat in the design dossier, verbatim or close to it, by `references/honest-limits.md` in binder-gauntlet, the de novo binder design skill in Anthropic's life-sciences GitHub repository.